`skill://` is the URI scheme that the Model Context Protocol (MCP) Skills Extension conventionally uses for skill files. Under SEP-2640 (created 2026-04-23, Final status), each file in a skill directory becomes its own MCP resource. A skill, meaning a directory with a `SKILL.md` that holds workflow instructions for an agent, is addressed by URI and may be read directly. The `SKILL.md` of a skill named `git-workflow`, served with no organizational prefix, has this URI:

```
skill://git-workflow/SKILL.md
```